A developer at a travel booking site wrote a checker for Anthropic's signed access records. It downloads public keys from the server and trusts all of them, although they come from the same API it is checking.

For the Access Transparency transparency log (beta, read through the Compliance API), the verifier key set is untrusted input like any other response, so it gets filtered in the first step of a run. For each key, the developer base64-decodes `public_key` and computes the SHA-256 of the decoded bytes. That value, computed locally, is the key's fingerprint.

A key is kept only when two conditions hold: the verifier supports its algorithm, and its fingerprint appears in Anthropic's Published key fingerprints table. The checker also keeps each key's dates from that table, since a later step decides which signatures are required according to which keys were signing on a given date.